**I ran my custom tool. How do I hand its output back to the Managed Agents session from Java?**

Send it to the session as an event. For Claude Managed Agents in the Anthropic Java SDK (beta), build a `BetaManagedAgentsUserCustomToolResultEventParams`, wrap it in `EventSendParams`, and pass it to `events().send`. Both params classes live in `com.anthropic.models.beta.sessions.events`.

```java
import com.anthropic.models.beta.sessions.events.BetaManagedAgentsUserCustomToolResultEventParams;
import com.anthropic.models.beta.sessions.events.EventSendParams;

client.beta().sessions().events().send(session.id(), EventSendParams.builder()
    .addEvent(BetaManagedAgentsUserCustomToolResultEventParams.builder()
        .customToolUseId("sevt_abc123")
        .addTextContent("All 42 tests passed.")
        .build())
    .build());
```

`customToolUseId` takes the `id` of the `agent.custom_tool_use` event you are answering, and `addTextContent` carries the output. Before running the tool at all, check that event's `evaluated_permission`: confirm an `ask` first, and never run or answer a `deny`.